A reviewer of the Anthropic SDK for Go who sees `panic(err)` after a failed call in `examples/` should leave it alone. The same holds for `WorkPoller`, or any type whose `Next` takes no context, storing a `context.Context` field. No report is wanted when a caller's own `json.Unmarshal` into a param type drops unknown keys, or when middleware for platform translation or request signing reads every request. An exported hook named `Reset…ForTest` passes because the name marks it as a testing aid. The anthropic-sdk-go `REVIEW.md` grants these exemptions under "This repository's own rules".